Claude Desktop on 3P (third-party inference) with `inferenceProvider` set to `anthropic` accepts one of three credentials for the Claude API. Claude Console sign-in lets each user sign in through the browser. A static API key goes in `inferenceAnthropicApiKey` in the managed configuration. A credential helper, set in `inferenceCredentialHelper`, is an executable that fetches a short-lived credential at runtime. When the configuration has neither a static key nor a helper, each user sees **Sign in with Claude Console** on first launch.